**`transcripts_storage` in `org_workspace_policy_updated`**

`transcripts_storage` is an optional field of the `org_workspace_policy_updated` activity in Anthropic's Compliance API, returned by `GET /v1/compliance/activities`. It says whether a Workspace that retains inference data must keep copies of its transcripts and cases in External Storage after the Workspace Policy update, and which storage it may use. The value is an `Optional`, `RequiredAny` or `RequiredSpecific` object, or null. It is included only when the organization is enabled for it.